**Matching an agent need to a Claude Agent SDK feature**

Four common needs map to four features. Work that calls for a domain expert, like analyzing the financial impact of new hires, goes to a subagent. A record of what the agent changed, or a guardrail on its activity, comes from hooks. Speaking differently to different stakeholders is handled by output styles. Sparing users from typing a long prompt is the purpose of slash commands. The Claude Cookbook applies this division of roles in its Python example agent, the AI Chief of Staff.